**The model selector in Claude's voice mode**

The model selector in voice mode, Claude's spoken conversation feature, switches models during a conversation. The user taps or clicks it and chooses a model without picking a specific generation; the models offered follow the user's plan, and Claude Fable is not currently available there. Voice mode can use a different effort level from the one picked in text chat. If effort appears in the model selector during voice mode, it can be changed there.